**My internal smoke test sends no customer ID, and it began failing in the workspace we dedicated to one client. Isn't the ID optional on the Claude API?**

Ordinarily, a request with no ID is simply not attributed to an end customer. That changes once a workspace has a user profile attached. A user profile is Claude Platform's record for one end customer, identified by a `uprof_` ID. Every inference request through such a workspace must carry that exact profile's ID, and the API rejects a request with no ID or a different one.

The attachment comes from setting `user_profile_id` in Create Workspace or Update Workspace. To fix the smoke test, send the attached profile's ID in the `anthropic-user-profile-id` header, or set `user_profile_id` in the Python SDK.